**Getting recurring Slack work done without asking each time**

A team that keeps typing the same request in Slack, such as a request for a project status digest, can have that work repeat by itself. The feature for this is a routine, which makes a scheduled job out of any use case. Routines belong to Claude Tag, the way teams use Claude in Slack through an `@Claude` mention. Besides running on a timetable, a use case can be configured so that Claude watches the channel and does not wait for someone to ask.